A product manager at a legal software company sells a tool that law firms use to sift through documents for litigation. Her customers want AI help inside that tool, without opening a separate chat window, and she asks her engineers how to build it in. Anthropic's Claude for legal teams page gives two routes for embedding Claude into a legal platform or product: the API and the Agent SDK. It names three kinds of system that Claude can be brought into this way: contract lifecycle management, matter management, and e-discovery. Her product falls under e-discovery, so it is one of the named cases. A colleague whose team builds contract lifecycle management software would choose between the same two routes, the API or the Agent SDK.